**Can I just open our vendor's Anthropic application link with my individual account and my personal email? I'm the engineer who owns the vendor relationship.**

An individual account can't apply. To apply for zero data retention or Enterprise Frontier Safeguards (in beta) from a vendor's link to the Verification Portal, Anthropic's program application site, you must meet three requirements:

1. You hold the Organization Admin role in your company's organization on the Claude API.
2. You also hold the Organization Admin role in every organization that is already linked to that one in the portal.
3. You sign in with a work email address on your company's domain.

A personal email address fails the third requirement, and owning the vendor relationship doesn't replace the admin roles.